# Briefing: how canva-creator handles product photos

This briefing covers where the canva-creator skill, which runs approved campaign briefs in Anthropic's small-business plugin, gets its images, when it uploads them and where it declines to use them.

The first place to look is a connected storefront. The skill treats Shopify and Square as peers, and if either is connected, Claude begins by reading the product list during pre-flight, the checks that precede Stage 1. For each product named in the brief it collects the title, image URL and price. Claude treats that list as the opening photo inventory and limits its questions to products that lack an image in the store.

Reading the store does not move any files. The pull is read-only, and uploads to Canva wait until step 5 of Stage 2, the asset inventory. Even then, Claude uploads only the images that the slots of the approved calendar need.

An owner without a storefront gets a different check. Claude confirms one of two things: the path to product photos on disk, or that the brand kit is live in Canva.

Email rows stay out of Canva under any circumstance. The skill rules out templates, autofill, design copies, asset uploads and exports for them. One of its two reasons concerns photos directly: when image slots outnumber the available photos, email-template autofill produces placeholder graphics. The other is that variation thumbnails fail to render in chat previews. If the owner asks for a Canva email design anyway, the wording for redirecting that request is in `reference/gotchas.md`.